String values in a Claude API response are wrapped in double quotes, as JSON requires, but a shell variable or a printed line is usually wanted without them. `jq` can drop those surrounding quotes while it extracts the field, whether the field is the stop reason or a block of text. The option responsible is `-r`, used here on a response body held in `$response`:

```bash
stop_reason=$(echo "$response" | jq -r '.stop_reason')
echo "$response" | jq -r 'first(.content[] | select(.type == "text")).text'
```